Agent Proxy sits in the path of network requests that Claude makes in Claude Tag, where it serves as the network layer. A `curl` command that Claude runs in a channel goes through it. Domain entries, the host rules stored in a Claude Tag Bundle, affect the outcome: a matching allow entry lets the request through, and a matching block entry refuses it. Claude Enterprise organizations manage these entries with the beta Claude Tag API.